When does a tool-calling script in a Claude Managed Agents session with async tools (beta) count as over? Reaching the end of its code is not enough if one of its calls still lacks a result. Both conditions must hold, code completed and every call holding a result, unless the server ends the script. Until then the script is described as "open", the same word used for a call that has no result yet.